**The Regulatory Counsel Plugin: purpose and limits**

Anthropic's claude-for-legal repository on GitHub includes the Regulatory Counsel Plugin, named regulatory-legal. It watches regulatory feeds, compares ("diffs") new regulations against a team's library of policies, and surfaces gaps between the two. It is wired for the Federal Register API, direct regulator feeds and CourtListener.

The plugin learns each user's materiality threshold, meaning the line between changes that matter to that user and changes that do not, so it doesn't raise an alert for every commissioner's speech. Its README names this filtering as the plugin's value: everything is "technically a regulatory change," and the plugin learns what actually matters. The README also calls regulatory-legal the automated version of `reg-gap-analysis` in the privacy-legal plugin and suggests running the two together, with regulatory-legal watching and `reg-gap-analysis` doing the deep dive.

Three roles are the intended users. Compliance or regulatory counsel maintain the watchlist, triage gaps and coordinate policy updates. Privacy or product counsel receive filtered alerts relevant to their area. The GC (general counsel) is the escalation recipient for material gaps that carry deadlines.

According to the README, every output is a draft for attorney review, cited, flagged and gated, and is not a legal conclusion. The division of labor is stated directly: the plugin reads the documents, applies the user's playbook, finds the issues and drafts the memo, and a lawyer reviews, verifies and decides. The README adds that privilege markers are applied conservatively so nothing waives by accident, and that consequential actions such as filing, sending and executing wait behind explicit confirmation.